**Freeing a thread when a handler fails mid-stream**

Imagine rendering code that throws an exception after displaying a few chunks of Claude's streamed reply. The stream is now neither fully read nor closed, so the conversation's message thread (beta server-side storage on the Messages API) isn't free for the user's next question. Error paths need the same care as the normal path: either drain the remaining events or close the stream. This is a caller-side rule of Anthropic's SDK message thread helper whenever a turn is streamed through it.